Building a flashcard app on Claude Opus 5.6, a developer wants a difficulty hint to disappear after a single card. The first attempt marks the student's own message as expiring; the second invents a value meaning "after the reply". Each earns a validation error from the Messages API:

```text
messages.3.clear_at: clear_at is only permitted on role 'system' messages
messages.3.clear_at: Input should be 'next_user_message' or 'never'
```

The `clear_at` field, in beta with the header `mid-conversation-system-clear-at-2026-08-21`, is accepted on `role: "system"` messages alone and has exactly two values. `"never"`, the default, renders the message on every request that includes it. `"next_user_message"` makes it turn-scoped, so it renders only until a later user message exists. The hint therefore goes in a system message after the student's turn:

```json
{ "role": "system", "clear_at": "next_user_message", "content": "Make this card easier." }
```